**`CLAUDE_CODE_ADDITIONAL_DIRECTORIES_CLAUDE_MD`**

`CLAUDE_CODE_ADDITIONAL_DIRECTORIES_CLAUDE_MD` enables Claude Code to load `CLAUDE.md` files from additional directories, meaning those specified with the `--add-dir` flag. Support for this loading was added in Claude Code 2.1.20 on January 27, 2026, and it required the following setting:

```
CLAUDE_CODE_ADDITIONAL_DIRECTORIES_CLAUDE_MD=1
```